**The description field in a Claude Code custom subagent**

The description field of a Claude Code custom subagent is the text Claude uses to decide when to delegate work to that agent. A custom subagent is a reusable specialist defined in a markdown file under `.claude/agents/` or `~/.claude/agents/`. Anthropic's April 7, 2026 guide to Claude Code subagents advises writing the field around trigger conditions, not just the capability. Its comparison: "Reviews code for security issues before commits" routes better than "security expert."